**Q: We're switching to a different OAuth client and a new token URL. What happens to our `anthropic_beta_vault_credential` when we apply that?**

It gets replaced. Both values sit in the `auth.mcp_oauth.refresh` block of this Anthropic Terraform provider resource. `client_id` is the OAuth client ID used when refreshing the access token, and it can't be changed after the credential is created. `token_endpoint` is the token endpoint URL used for the refresh, and it is marked sensitive. Neither argument can be updated in place, so a change to either one makes Terraform destroy the credential and re-create it. Both are required arguments of the `refresh` block.